AI for Science is Anthropic's grant program for ambitious research projects that need more credits than a seat provides. It is application-based and reviewed on merit. Groups on the Claude Team plan for scientists, Anthropic's promotional plan for verified research groups, can apply to it for extra usage or API credits to support months of sustained work.